**`include_system_cas` versus `ca_file` on the Claude Enterprise MCP tunnel proxy: which one for an `https://` route?**

It depends on the certificate authority (CA) that the route uses. For a public CA, or one that you added to the proxy's image, set `upstream.tls.include_system_cas` to `true`. Each dot stands for a nested key:

```yaml
upstream:
  tls:
    include_system_cas: true
```

For any other private CA, set `upstream.tls.ca_file` to a bundle that holds the CA and is mounted in the proxy's container.

These settings are shared by all routes, so keep any CA that's already in the bundle and reuse an existing `upstream` key. They belong under `gateway.config` in chart values, or in `config/mcp-proxy.yaml` on Docker Compose.